**Troubleshooting: a Claude API memory version comes back without its content**

*Symptom.* You are working with memory stores in the Claude API (beta), and a memory version, meaning one recorded change in a memory's history, has no usable `content`, although the request succeeded.

*Cause 1: the version was redacted.* Redaction is the only operation able to change a version after it has been written. Retrieving a redacted version does not produce an error. The call succeeds, and four fields are set to `null`: `content`, `path`, `content_size_bytes`, and `content_sha256`. To find out whether this happened, look at `redacted_at`.

*Cause 2: the view.* The optional `view` query parameter, of type `BetaManagedAgentsMemoryView`, governs whether a `memory` or `memory_version` in a response includes its `content`. Its default depends on the operation. List, create, and update operations use `basic` unless told otherwise, whereas retrieve operations use `full`. If the object came from a list call, fetch it with Retrieve a Memory Version (`GET /v1/memory_stores/{memory_store_id}/memory_versions/{memory_version_id}`) or set `view` to `full`.

*What to compare against.* The sample 200 response for a retrieved version has thirteen fields. Identity and placement come from `id`, `type` (`"memory_version"`), `memory_id`, `memory_store_id`, and `path`. The change is described by `operation` (for example `"created"`), `created_at`, and `created_by`. The stored data appears in `content`, `content_sha256`, and `content_size_bytes`, and redaction is covered by `redacted_at` and `redacted_by`.